`limit=10` in the Python SDK and `--limit 10` in the `ant` CLI look alike but act differently on the Claude Admin API member list. The Python argument sets the page size, and the returned iterator goes on fetching pages past the tenth member:

```python
for user in client.beta.organization.users.list(limit=10):
    print(f"{user.id}: {user.email} ({user.role})")
```

The CLI flag caps the results, so `ant beta:organization:users list --limit 10` ends after 10 members at most.